**How does setup work with WeInc's Domain for Anything plugin? I own acme.com and I'd like it to open my Linktree, but I've never touched DNS.**

You ask Claude in chat, with a request like "point acme.com to my Linktree". WeInc's listing for the Domain for Anything plugin says that Claude sets this up in seconds. WeInc does two things for you: it issues the secure https certificate for the domain, and it gives you the one DNS record that you need. Your part is to add that single record at the place where you bought the domain.